Two engineers on a game studio's tools team both run Claude Code natively on Windows. When they compare sessions, Claude Code runs shell commands through PowerShell on Deon's machine and through Bash on Priya's. Deon wonders whether his install is broken.

Nothing is wrong. The difference comes from Git for Windows, which is optional for Claude Code on native Windows. Priya has it, so Claude Code uses Git Bash, a shell that Git for Windows provides, for its Bash tool. Deon lacks it, so Claude Code runs shell commands via its PowerShell tool instead.

If Deon wants Bash, he installs Git for Windows from `https://git-scm.com/downloads/win`. That also matters for one more feature: Claude Code's Monitor tool needs Git Bash, just as the Bash tool does.